A help desk technician at a university on Claude Enterprise gets a ticket: a seasonal staffer lacks a plugin that is supposed to be mandatory for everyone. The plugin is indeed **Required** for the organization.

A group setting explains it. On Enterprise, the availability chosen for a user group replaces the organization-wide setting for that group's members, even when the group's setting is stricter. The staffer belongs only to a group set to **Not available** for this plugin, so the organization's **Required** setting doesn't reach them.

The override also runs the other way. A plugin that is **Not available** organization-wide can be set to **Installed by default** or **Required** for one group. To check, open the plugin's menu on the **Inventory** tab or **Plugins** page in **Organization settings**, then compare **Default access**, the organization-wide value, with what **Group access…** holds.